The `session.usage` event in Claude Managed Agents, a snapshot of a session's cumulative usage and list cost, is delivered in two places: the events list (`GET /v1/sessions/{id}/events`) and the session stream (`GET /v1/sessions/{id}/events/stream`). Because it is on the stream, a client reading live events learns the final cost of the work that hit a session's budget cap without making another request. The individual streams of child threads do not carry this event.